On-call duty at a regional internet provider changes hands weekly, and whoever carries the pager should sit in the on-call team inside Claude. So far an admin has swapped the names by hand, sometimes a day late.

A scheduled job can do the swap through the group member endpoints of the Claude Enterprise (claude.ai) Admin API. It first reads who is in the group, then adds the incoming technician and takes out the outgoing one:

```
GET    /v1/organizations/rbac_groups/{rbac_group_id}/members
POST   /v1/organizations/rbac_groups/{rbac_group_id}/members
DELETE /v1/organizations/rbac_groups/{rbac_group_id}/members/{user_id}
```

The `DELETE` path names both the group and the person. The job authenticates with an Enterprise Admin API key: group `GET` endpoints need `read:rbac_groups`, and group `POST` and `DELETE` endpoints need `write:rbac_groups`. Groups are not available to Claude Console organizations.